Before a renewal call, Farah asks Claude in the sales channel to pull a customer's account from the CRM. The summary looks tidy, but she isn't sure that she can quote its numbers to the customer.

Claude Tag fetched the record through a tool connected to the channel, so the way to verify it is to open the same account in the CRM and compare three things:

1. Is Claude's version current?
2. Is anything missing that she can see in the CRM?
3. Did Claude say where each figure came from?

Suppose Farah finds that the summary omits a contact listed on the account. She says so in the thread, and Claude corrects itself there. Because the exchange happens in a public channel, her teammates see both the correction and the fixed record.